quote-build, the skill in Anthropic's Claude for Manufacturing plugin that prices make-to-order jobs, needs no connector to run. The intake form and cost figures pasted in by the user are enough for it to work. It can also read an ERP such as NetSuite or Infor M3, a planning export and Autodesk Fusion, and its SKILL.md lists a specific fallback for each input that may be missing, including prior quotes, purchase-order history, the plant's quote template and plant cutting data.